**`output_config.effort` as the cost and latency control**

`output_config.effort` determines how much work Claude puts into an entire Claude API response. It is distinct from `thinking`, which determines whether Claude thinks in thinking blocks. Reducing effort scales down the whole response, thinking included, so it's the change to make for lower cost or latency. These request fields keep adaptive thinking on Claude Opus 5 while lowering effort:

```json
{
  "model": "claude-opus-5",
  "thinking": {"type": "adaptive"},
  "output_config": {"effort": "low"}
}
```